A component, in the presentation contract of anthropics/commerce-agents, is a tool that the model calls. The arguments of the call hold the model's judgment: which ids to show, their order, the reason or note attached to each, and what to compare on. They do not supply the facts. Titles, prices, images, metric values and change records are joined in by the server from records that tools returned during the session. As a result, the frontend never renders a value authored by the model.